**Manual** mode sets approvals for designs and slide decks in a task in Claude Desktop on third-party (3P) 19.56994.0 or later. Claude asks before it creates one and before the task first saves each one, and it can then make small changes without asking. In version 20.24353.0 or later, it also asks each later time that it saves files to one, until the user chooses **Allow for this task**. Claude still asks before some changes, such as uploading an image or a font, and before adding a file directly from the user's folders unless that choice covers the file.